The Reader section of `preferences.example.md`, the template in Anthropic's daily-brief quickstart for Claude Managed Agents, identifies the person the weekday Slack brief is written for. It has two entries, and the IDs shown are placeholders:

```markdown
## Reader

- Your name, Slack user ID `U0456789123`, GitHub login `your-login`. The agent uses these to find pull requests waiting on you and threads you already answered.
- What you act on: reviews and decisions waiting on you, incidents and their follow-ups, people who are blocked.
```

One entry supplies identity details, and the other names the kinds of items that this person acts on.